Two habits from older response handlers cause trouble on Claude Sonnet 5.6. One is taking the first block as the answer through `content[0].text`, which fails whenever a `thinking` block leads the response, and any response may open that way. The other is discarding or modifying thinking blocks between tool calls; each one, even when empty, has to be returned exactly as received. Messages API code should therefore preserve those blocks in tool-use loops and pick out content by each block's `type`, as in this Python:

```python
for block in response.content:
    if block.type == "text":
        print(block.text)
```